**MCP connector format for tunneled servers in the Messages API**

The MCP connector, the Messages API beta for remote Model Context Protocol (MCP) servers, also handles servers behind MCP tunnels on Claude Platform (research preview). The request body and `anthropic-beta` header keep the standard format, for example the `mcp-client-2025-11-20` beta. Only the `url` in `mcp_servers` is tunnel-specific, as in this Python argument:

```python
mcp_servers=[
    {
        "type": "url",
        "url": "https://echo.YOUR_TUNNEL_DOMAIN_HERE/mcp",
        "name": "echo",
    }
],
```

The Tunnels API has a separate beta, `mcp-tunnels-2026-06-22`.